**Q: I'm the Organization Owner on our Claude Team plan. If I set up ToolUniverse on the admin side, does everyone just have it working?**

Not quite, because setup has two parts. On Team and Enterprise plans, your part as Organization Owner is to make the ToolUniverse desktop extension available to the organization. You do that under Admin settings > Connectors, on the "Desktop" tab. What you do on that tab depends on whether the Desktop Extension Allowlist, which restricts the extensions users can access, is on or off. The second part belongs to each person: they download the Claude Desktop App and install the extension themselves through Settings > Extensions > "Browse extensions" > "ToolUniverse" > "Install".